After an employee typed her password into a fake sign-in page, a chief operating officer asks how such an attack usually unfolds. Anthropic's July 22, 2026 article on Outtake, an AI cybersecurity platform, describes a process that attackers typically follow when targeting a company, and says AI has accelerated it.

First, attackers weaponize public data. Before breaking into anything, they harvest publicly available information about the organization, its executives and its employees. Second, they build impersonations as lures, turning that intelligence into bait such as a fake website with a fraudulent login page that tricks victims into handing over credentials. Third, they exploit internal systems: the access gained from the lure helps them get inside the perimeter and reach the organization's most valuable and sensitive assets.

The employee's fake sign-in page belongs to the second stage.